Checking project status, reviewing history and tracking work items can all be done from Claude without switching tools once Claude has access to cross-platform Git data. The GitKraken plugin in the Claude plugin marketplace supplies that access, and the component behind it is the GitKraken MCP server, which the listing identifies as what powers the plugin.